Two questions predict whether a Messages API request is among the listed failures for a `limited` cloud sandbox in the Claude Managed Agents beta, in stages from December 14, 2026. First, who owns the key? Another organization's key gets 403 on the Messages API, the Message Batches API, the Models API and similar requests. Second, what does the request do? One kind fails even with the session's organization's key, returning 400 there and 400 or 403 for another organization: a request that redeems a fallback credit.